**Subagents in the grant stop procedure**

Subagents are in scope whenever you stop an agent's access under workload authorization grants (beta), the self-hosted Claude Managed Agents feature that gets agents OAuth tokens for protected MCP servers. The set to cover is every subagent listed by any version of the agent. Take the MCP server's entries and toolsets off the agent and off each of those subagents. From then on, new calls under the grant fail, although one in progress can still finish. Next, have the authorization server refuse the agent and the subagents and revoke their tokens.